**Why does plan mode keep prompting me for shell commands when `sandbox.autoAllowBashIfSandboxed` is `true`?**

That setting normally lets the sandbox replace the prompt for sandboxed Bash commands, but Claude Code skips the substitution in plan mode. What you see depends on your rules.

If you have no ask rule, the built-in read-only commands still run without a prompt, and every other shell command follows the regular permission flow for as long as you are planning.

A bare `Bash` ask rule is stricter. In plan mode it makes every Bash command prompt, sandboxed read-only commands included, just as it would outside sandboxing. If even harmless reads are asking for approval while you plan, look for that rule in your settings.